Saving time is the goal behind the automated recommendations that Millennium's risk managers will deliver using frontier intelligence, according to a statement in Anthropic's August 6, 2026, article on the investment firm's digital risk analyst. The statement credited Claude with reasoning through risk positions, explaining daily changes and carrying what it learned into the next question. Those claims were made by Peter Nolan, Anthropic's Head of Asset and Wealth Management.